How can a Go program record which of its own users a Claude Managed Agents vault belongs to? A vault, which holds credentials for MCP servers, accepts string key-value pairs at creation, so an ID from the application's user system can travel with it under a key like `external_user_id`. A readable label is set alongside as an ordinary string.

```go
vault, err := client.Beta.Vaults.New(ctx, anthropic.BetaVaultNewParams{
    DisplayName: "Bob",
    Metadata:    map[string]string{"external_user_id": "usr_def456"},
})
```

The pairs go in `Metadata` (type `map[string]string`), the label goes in `DisplayName`, and the SDK method is `client.Beta.Vaults.New`.